# How to run latency experiments on a Claude API agent

1. **Build an eval from your own tasks.** Published numbers may not transfer. The Claude Cookbook's latency results (November 2, 2026) came from a synthetic workload whose tools replied instantly, so they leave out the waits of real lookups.

2. **Fix a quality bar before testing.** Decide the lowest accuracy you will accept. Some of the fastest settings fail on accuracy, and the bar removes them.

3. **Rerun the eval on every change.** Test combinations of levers, then ship the quickest combination that passes.

4. **Trust direction over size.** Latency is nondeterministic. A finding that a lever helped or hurt is more dependable than the exact amount. Additional trials reduce noise, though enough of them can become too expensive.

5. **Account for influences outside the API levers.** Traffic load, time of day, rate limits, and your network and client all affect timing. So does the route: the Claude API directly or a cloud platform, and which region.

6. **Note which models and interface the results cover.** The cookbook's testing centered on 5.5 models and the Messages API. Output speed, thinking and settings like fast mode can change from one model generation to the next. An agent built on the Agent SDK, Claude Code or another framework has further latency levers that those tests did not include.